Before paying for a long tuning effort on a wedding-speech drafter built on the Claude API, its developer wants to know whether her test suite could even notice a better prompt. An eval (a set of cases scored by a grader) can detect a change when it passes four checks.

1. The noise floor, meaning the smallest difference distinguishable from chance, is small enough for the decision. She compares it with the headroom and with the smallest gain she would ship.
2. Train and test cases come from the same population, drawn at random and never by baseline score.
3. The mechanism is wired. Disabling the tool, memory store or instruction file lowers the score, and enabling it shows up in transcripts.
4. The headline number recomputes from per-case `grade` values.

She runs these before the first full pass and again before round 1 of tuning.